Paying a faster model's rates for most generated tokens, while coming close to the quality that a higher-intelligence model reaches on its own, was the purpose of an April 9, 2026 beta launch on the Claude API. In that arrangement the faster model, called the executor, did the bulk of the generation, and the stronger model, called the advisor, supplied strategic guidance partway through. The pairing targeted long-horizon agentic workloads. It is named the advisor tool, and at launch it was turned on with the beta header `advisor-tool-2026-03-01`.